**Q:** We decided against async tools on the Claude Messages API, so every call returns an ordinary result. I assume that takes prompt injection off our list?

**A:** Keep it on the list. Prompt injection can happen with any tool, whether or not you use async tools (slow calls answered with `status: "running"` and completed later). What matters is where the text in a tool's output comes from. A ticket, an email, a build log or a fetched page all carry text from sources outside your control. An attacker who can influence that text might embed instructions that try to redirect Claude, which is called indirect prompt injection. A support agent that reads customer tickets through a fast, ordinary tool is exposed in this way. Async tools raise the chance further, because a result can arrive long after its call.